Keeping a team aligned and productive is the benefit claimed for moving Claude's output onto Zoom whiteboards. The idea, as stated in a Claude marketplace listing, is that insights and diagrams produced with Claude become visual whiteboards in Zoom, which streamlines the workflow. The listing that makes this claim belongs to the plugin Zoom Whiteboard for Claude.